JSON Web Tokens (JWTs) carry agent identity in self-hosted Claude Managed Agents. Your server signs a short-lived JWT that names one agent and attaches it to that agent's MCP calls. On the other end, the receiver, which is an MCP server or gateway, checks the token against the public keys that you publish. After that check, the receiver knows which agent is calling and can give each agent its own access.